SEP-2640, the Model Context Protocol (MCP) Skills Extension (Final, created 2026-04-23), defines no shared version or cache token linking a `resources/directory/read` result to a skill entry. A host therefore cannot determine whether the two describe the same server snapshot. The entry's manifest, its `resources` file list, is authoritative for what the host may read under its current approval. A directory read is a live observation that may be ahead of or behind the manifest, and hosts MUST NOT treat it as extending the manifest.